Sending a temperature of 0.2 to `claude-sonnet-4-6` is still possible from the `anthropic` Python SDK 1.x, even though the keyword argument now raises `TypeError`. The value has to reach the request JSON directly, and `extra_body` does that by merging its contents unchanged. Use it only if the code evidently relies on the setting, the model accepts it, and requests go out on Claude API version `2023-06-01`; if any one of these is missing, delete the argument.

```python
client.messages.create(..., model="claude-sonnet-4-6", extra_body={"temperature": 0.2})
```